To let coding work proceed in parallel rather than in one thread, a developer can direct a single coordinating agent, called an orchestrator, which breaks the task down, distributes the work, synthesizes results and controls quality. Specialist agents take the pieces: architecture and design, implementation and coding, testing and validation, and review and docs. Each specialist has its own dedicated context, and their results are combined into one integrated output. Anthropic's 2026 Agentic Coding Trends Report calls this arrangement the multi-agent hierarchical architecture.